# Custom tools and MCP toolsets compared in `anthropic_beta_agents`

The `anthropic_beta_agents` data source in the Anthropic Terraform provider (public beta) lists agents under `items`, and each agent's `tools` can include a `custom` block or an `mcp_toolset` block. Both are read-only, but they are organized differently.

| | `items.tools.custom` | `items.tools.mcp_toolset` |
|---|---|---|
| Number of attributes | Four | Three |
| String attributes | `name`, `description`, `input_schema` | `mcp_server_name` |
| Nested attributes | `permission_policy` | `configs`, `default_config` |

A custom tool describes itself directly. It has a `name` and a `description`, both Strings, and an `input_schema`. That schema attribute is also typed as a String, and it holds the JSON Schema for the custom tool's input parameters. The fourth attribute, `permission_policy`, is the permission policy for this tool.

An MCP toolset is tied to a server instead. Its String `mcp_server_name` sits beside `configs`, which is an attributes list, and `default_config`, which is the resolved default configuration for all tools from an MCP server.

The two blocks also differ in where a policy appears. On a custom tool, `permission_policy` is a direct attribute, and it can be absent when none was set. An absent policy on a custom tool means `always_allow`, so a missing value still has a defined meaning. On an MCP toolset, `permission_policy` is not among the three top-level attributes; it is nested inside `configs` and `default_config`.